**Q: I've heard my subscription level can matter before a connector is even built, and that the build-connector skill covers this. True?**

True. The build-connector skill in Anthropic's Small Business plugin notes that API access is frequently gated to higher subscription tiers, and that building against an API the owner cannot use is a wasted afternoon that happens often. The failure it describes is reading the docs, building the connector, and learning at test time that the token endpoint returns 403. To avoid that, it tells Claude to ask about the plan before building. Its sample wording is:

```
One thing before I build: ServiceTrade puts API access on Pro and above.
Which plan are you on?
```